# Questions and answers: worktree and folder obstacles in the Claude Desktop Code tab

**My prompt box is in the middle of the window. Where is Worktree?**
**Worktree**, which runs a session in an isolated Git copy of the project, sits at the bottom of the **Runs on** menu. If a saved local or SSH environment hides that menu, make **Worktree** the environment's default. When the session has several folders, go to **Branch** in **Runs on**, select the one to isolate, and use **Worktree** at the bottom of its branch list.

**What must be installed?**
Session isolation needs Git, which most Macs include by default. Run `git --version` in Terminal; Git is installed if a version number appears.

**How do I drop a folder I added?**
Right-click its name in the **Environment** card of the session details panel and select **Remove folder**. This needs Claude Desktop v18.57950.1 or later.

**I added `work` and `work/api`, and removing `work/api` fails. Why?**
It lies inside another added folder. Remove `work`, then `work/api`.

**What about the project folder, or a cloud session's repository?**
For these and any other case where removal isn't possible, delete the folder from **Folders** in the session's saved environment if it is listed, then start a new session without it or any folder containing it.

**Is a removed folder off limits to Claude?**
No. A parent folder in the session, the `permissions.additionalDirectories` setting, or Auto or Bypass permissions mode are examples of ways Claude can still reach folders that were removed or never added.